`npx skills` is a popular skills installer maintained by Andrew Qu, Vercel's Chief of Software. About a month after Qu's registry skills.sh launched, someone at Cloudflare published a spec for URL-based discovery of skills, which lets skills be found at something like a `/.well-known/skills` path on a domain. Qu thought it was a great idea and implemented it in `npx skills` right away. In parallel, he watched it move up the official spec progression.